**Design note: gating application features on Claude model capabilities**

Consider an application that lets users choose a Claude model and then shows controls for image upload, structured outputs and adaptive thinking. The design question is how it learns which controls apply. The Claude Models API is built for questions of this kind: how large a model's context window is, whether it supports vision, thinking or effort, and which models have a given feature. It also allows the application to choose a model by capability at runtime.

Each control maps to one path on the model object:

| Feature | Path |
|---|---|
| Vision | `capabilities.image_input.supported` |
| Adaptive thinking | `capabilities.thinking.types.adaptive.supported` |
| Structured outputs | `capabilities.structured_outputs.supported` |
| Context management | `capabilities.context_management.supported` |

With the Anthropic Python SDK, the gating code first confirms that `capabilities` is not `None`:

```python
m = client.models.retrieve("claude-opus-4-8")
if caps := m.capabilities:
    show_image_upload = caps.image_input.supported
    show_adaptive = caps.thinking.types.adaptive.supported
```

Thinking should be gated by type. Claude Opus 4.8 (`claude-opus-4-8`) shows why: its response marks thinking as supported overall and the `adaptive` type as supported, while the `enabled` type is unsupported. A control tied to `enabled` would need to stay hidden for that model.

The remaining values for Claude Opus 4.8 would switch on the image and structured-output controls, since both features are supported, as is effort, including `low` and `max`. Any size limits in the interface can come from the same response, which gives `max_input_tokens` as 1000000 and `max_tokens` as 128000.